`client.beta.agents.*`, `client.beta.environments.*`, `client.beta.sessions.*`, and `client.beta.vaults.*` are four SDK call groups used with Claude Managed Agents (beta). For every call in these groups, the Anthropic SDK automatically sets the beta header `managed-agents-2026-04-01`. Managed Agents, the Anthropic-hosted surface for server-managed stateful agents, requires that header, so calls made through these four groups meet the requirement without the developer adding it.